When Claude needs to understand Python source semantically, for example to check a type error, resolve an import, locate a definition, list references or read hover type information, the MSApps Python LSP plugin has a skill written for those situations. A mention of "Python LSP" is among the phrases meant to trigger it. The skill is called `python-lsp`, and MSApps ships it as part of the plugin.